`Versions` is a sub-resource of `client.Beta.Agents` in the Anthropic Go SDK, and it exposes the version history of an agent in Claude Managed Agents. An agent there is a persistent object that gains a new version whenever an update changes it. The sub-resource's `ListAutoPaging` method takes a context, the agent ID and an empty `anthropic.BetaAgentVersionListParams{}` struct. What comes back is an auto-paging iterator that covers all versions of that agent.

```go
iter := client.Beta.Agents.Versions.ListAutoPaging(ctx, agent.ID, anthropic.BetaAgentVersionListParams{})
```

Here `client` comes from `anthropic.NewClient()`, and the call lives in the SDK's beta namespace.